A fresh laptop arrived for the developer of a furniture-assembly helper, with Helm 4.1.0 installed and a cluster login limited to one namespace. Tomorrow she is supposed to move the sandboxes of self-hosted Claude Managed Agents on Google Kubernetes Engine (GKE) to the newer Agent Sandbox API, `v1beta1`, which GKE's automatic upgrades bring in to replace `v1alpha1`.

Neither her tool nor her login qualifies yet. The move requires either Helm 3, or Helm 4.1.1 or later. Version 4.1.0 falls between those two, so she can install Helm 3 or update to at least 4.1.1.

Whoever runs the move also needs cluster administrator rights. The work reaches beyond one namespace: one step patches Agent Sandbox objects across the whole cluster, and another patches the status of four custom resource definitions. She should obtain those rights or hand the move to someone who holds them.